Designing, building, and publishing a production-ready app using only a phone, with no code written by the person making it, is what the Vibecode platform teaches. The work happens in natural conversation with Claude. Among Anthropic's customer stories, Vibecode appears as a Claude Platform case study on accelerating mobile app development.